Users may see Claude suggest plugins in the desktop app's Code tab or in the conversation of a cloud session even when the administrator never enabled marketplace suggestions for Claude Code. On those two surfaces, suggestions don't depend on the managed setting `pluginSuggestionMarketplaces`. Leaving that key unset won't stop them, so an administrator who wants them off has to use the separate control for those suggestions.